A property management company's developer gathers a list of IDs in the evening and works through it overnight against Claude Platform's Compliance API. Anything that fails moves to the back of the line, so a few entries have been circling for a week.

Those entries return 404 Not Found, and each message names the resource that was requested. Such a message usually means that the resource was deleted or never existed. Sending the request again is generally pointless, so the worker should take the item out of the queue.

"Usually" is deliberate. Some Compliance API 404s are exceptions that mean something else, so a rule that discards every 404 blindly is too broad. A safer design drops the item when the message names that resource and sets the remaining 404s aside for review, along with their `request-id` header values.